**Our old codebase has basically no docs, and I'm worried the knowledge of how it works will disappear. Is that something people use Claude Code for?**

Anthropic says so. "Documentation generation" is one of the five uses on its code modernization page, where the company describes teams using Claude Code to create modern documentation from undocumented legacy code. The starting point is the legacy code itself, and the output is documentation that didn't previously exist. Anthropic gives the purpose as "capturing institutional knowledge before it's lost," meaning the understanding of a system that an organization has built up over time.